**Worked Example: One Coding Session in Claude Code 2.1.286**

A developer is changing application code with version 2.1.286 of Claude Code, Anthropic's agentic coding tool. Her project skills include one named `verify`.

1. **Editing the prompt.** She has typed a prompt of several lines and wants to rework one of them. With the cursor on that line she presses Ctrl+G, which opens the external editor. Her editor takes a line number, so it opens on the line where her cursor was.

2. **Redirecting a subagent.** While a subagent is running a command, she opens its view and types a correction. She sends it with ctrl+enter, the send-now key. The subagent's running command moves to the background and her message is read right away. If a skill's own shell command had been running when she pressed the key, it would have moved to the background instead of ending.

3. **Reading a fallback notice.** Suppose a model fallback occurs that drops the context window from 1M to 200K tokens. The model fallback notice in this version says so, and the autocompact-thrashing error reports the same drop.

4. **Committing.** Because a skill named `verify` exists, the commit guidance tells Claude to run it right before committing. The same guidance would apply if `verify` were among her user skills instead of her project skills. There are two exceptions, docs-only commits and tests-only commits. Her commit changes application code, so neither exception applies.